**Moving from the browser toolset to the computer toolset: which options carry over**

A URL policy, a file policy, and a state report exist only for browsers in the Claude SDK toolsets, so a desktop agent has none of the three. The options that do carry over are `confirm`, `configs`, and `tool_configs`, the last spelled `toolConfigs` in TypeScript, and they are supplied just as they are on the browser class. The class with this option set is `BetaAbstractComputerToolset20260801`, which serves the computer use tool and is in beta in the Python and TypeScript SDKs.